**Quick cheat sheet, please: what's inside a progress update block for each thinking `display` value?**

Progress updates (beta) are the notes that supported models, such as Claude Mythos 5.2 and Claude Sonnet 5.6, write between tool calls as `thinking` blocks. In the Claude API, `display` controls their content:

| `display` | Update block contains |
|---|---|
| `"omitted"` | Nothing. This is the default on supported models. |
| `"updates"` | Text. Requires the `thinking-display-updates-2026-08-18` beta. |
| `"summarized"` | Text, with nothing to distinguish it from reasoning. |
| `"titles"` | At most one thinking title. |

Of these four, `"updates"` is the value under which every `thinking` block with text is an update. Whichever value you choose, an individual update block can still come back empty.